**Our HTTP library resends failed POSTs on its own. Harmless for Claude token refreshes?**

It isn't harmless. In Claude Platform Linked billing (part of the Claude Platform OAuth beta), each customer refresh token works once. The single exception is one repeat within 30 seconds, which exists so that you can recover a response that never reached you. If the same refresh token arrives again more than 30 seconds after its first use, the customer's connection ends and you have to link that customer again. A library that resends on its own schedule can cross that line without your code knowing. Disable automatic retries for the refresh request in the HTTP client, and do the same in any proxy that the request passes through.